Zapier for Real Estate is a plugin listed in the Claude marketplace on claude.com, at claude.com/marketplace/plugins/zapier-for-real-estate. Its listing names three kinds of users: real estate agents, teams and brokerages. The plugin is described as working real estate leads and deals in Follow Up Boss, kvCORE and Lofty, and its tasks can be run once from a chat or set up as an automation.